**Worked example: a sales team plans three tools on Base44**

Consider a sales team in a large company that wants tools shaped around its own way of selling. Base44, an app-building platform in the Claude Marketplace, lists uses that match three of the team's needs.

**Need 1: a place to follow deals.** This falls under CRM (customer relationship management) and pipeline management. The team builds a sales pipeline that maps to how it actually works. Reps then have a single place to track deals, log activity and see forecasts, and they are not asked to adapt to a generic template.

**Need 2: numbers the team can maintain.** Self-service reporting addresses this. Base44's listing describes giving every department a dashboard that the department can update itself. The sales team would connect to its own data and build views around the metrics it actually tracks, and any other department could do the same with its own figures.

**Need 3: preparation before calls.** Here the team builds an internal AI assistant, which is an AI tool made for a specific team need. A pre-call briefer is one of the examples the listing names, alongside a policy Q&A bot and a contract generator. Each of these works on the organization's own internal data.

One claim from the listing applies to all three tools. It says that Claude powers the reasoning inside every Base44 app, so that the team can work with its own processes, data and internal knowledge without passing the job to a developer.